When you add a webhook by hand so that a GitLab-hosted plugin marketplace syncs automatically to your organization on claude.ai, the token from Claude goes into GitLab in one of two ways. You either paste it straight into the **Secret token** field, or you select **Generate signing token** and overwrite GitLab's generated value with Claude's token, which is the **Signing token** case. You learn which field applies from the **Finish webhook setup in GitLab** dialog. The GitLab configuration behind this sync is in public beta.